**Message Threads and context editing**

Message threads, the Claude Messages API beta that stores a conversation on the server under each response `id` (header `message-threads-2026-08-12`), don't support context editing in general. There is exactly one exception: `clear_thinking_20251015` with `keep: "all"` can be used on a request that has the `thread` field. Every other context editing configuration is unsupported, including `clear_thinking_20251015` with any `keep` value other than `"all"`.